**A teammate told me `anthropic-version` is a required header when fetching a Message Batch. Is that right, and are there other headers I should know about?**

For this endpoint it is optional. The Claude API's Retrieve a Message Batch endpoint, `GET /v1/messages/batches/{message_batch_id}`, accepts two optional headers, and both take string values: `anthropic-version` and `anthropic-workspace-id`.

When you include the version header, it looks like this in curl:

```bash
-H 'anthropic-version: 2026-10-21'
```

The workspace header shows up, for instance, in a request made through Claude Platform on AWS:

```bash
-H "anthropic-workspace-id: $ANTHROPIC_AWS_WORKSPACE_ID"
```

Credentials are a separate matter. A request to `api.anthropic.com` sends the API key as `Authorization: Bearer $ANTHROPIC_API_KEY`.